**When to opt in to the task-tracking tools**

The task-tracking tools (`TaskCreate`, `TaskGet`, `TaskUpdate`, `TaskList`, `TodoWrite`) give Claude a written todo list in a Claude Agent SDK session. Claude Code includes them by default only on Claude Opus 4.7, Claude Sonnet 4.6, Claude Haiku 4.5 and earlier models. Newer models track multi-step work without a written list, so they don't need the tools to finish such tasks. Opt a session in only when your application reads the resulting tool calls, either to log task activity or to render a progress display.